**Fewer false tool errors while Claude Code searches**

A search that finds nothing has not failed, and Claude Code 2.1.144 (May 19, 2026) stopped reporting it as a failed command. The change covered the "no matches" exit code 1 returned by four commands: `egrep`, `fgrep`, `git grep` and `git diff`. A second source of spurious errors was removed as well, because viewing a file with `head` or `tail` started to count for the read-before-edit check.